A news-monitoring product sends live questions to Claude during the day, submits large batches of articles overnight, and starts Managed Agents sessions for deeper research. Its developer wants a record of those three request types and their token counts, and she's unsure whether she must instrument both her code and the server side to get it.

Either kind of OpenTelemetry tracing on Claude Platform is enough for that list. SDK tracing and API tracing each capture Messages API requests, Message Batches API requests, Sessions API requests, and token usage. Her choice can therefore rest on setup. SDK tracing is configured in code, needs no permission, and covers clients that use the Anthropic SDK. API tracing is configured in the Claude Console or with the Admin API, needs Admin permission, and covers any client. If she later wants individual Managed Agents turns as well, only API tracing provides those.